**Does `disabled` work at every effort level on Claude Opus 5? A colleague says there's a cap.**

Your colleague is right. Claude Opus 5 and Claude Haiku 5.5 both turn off thinking on the Messages API with `thinking.type` set to `"disabled"`, but only at `high` effort or lower. With thinking disabled, Claude doesn't think at any point in the turn, and the response holds only text and tool calls. In the Python SDK:

```python
client = anthropic.Anthropic()

response = client.messages.create(
    model="claude-haiku-5-5",
    max_tokens=1024,
    thinking={"type": "disabled"},
    messages=[{"role": "user", "content": "Label as spam or not spam: You won a free cruise."}],
)
```

The same `thinking` value applies with `model="claude-opus-5"`.